Someone at a bike-share company hears a model name from a friend at another firm and wants it for a repair-ticket triage tool. She writes a short script that sends the name to the Claude API, expecting the error to tell her whether she misspelled it or simply lacks access.

The error cannot settle that question. A model that does not exist and a model her organization cannot use return the same response: HTTP 404 `not_found_error`, with a message that starts with `model: <id>`, where `<id>` is the ID she sent. The Claude API does not reveal whether a model exists to callers who cannot use it. She can check the spelling against the exact IDs in the models documentation. To see which models her own organization can use, she calls:

```text
GET /v1/models
```